Effort-only system messages, in beta on the Claude Messages API, consist of `role: "system"`, empty `content`, and a value for `output_config.effort`, with nothing else set. Their job is to switch the effort level partway through a conversation. Any turn may precede one, provided that it goes after everything already sent. The freedom ends when a system message with content sits beside it. Consecutive `system` messages are judged together, so the group must then follow a `user` turn (or an `assistant` turn ending in a server tool result) and either end `messages` or precede an `assistant` turn.